**Q: What comes back after I add a file to a session through the Claude API? I'd like to log the result.**

The beta Add Session Resource endpoint (`POST /v1/sessions/{session_id}/resources`) returns a `BetaManagedAgentsFileResource` object. Anthropic's example of a 200 response looks like this:

```json
{
  "id": "sesrsc_011CZkZBJq5dWxk9fVLNcPht",
  "created_at": "2026-03-15T10:00:00Z",
  "file_id": "file_011CNha8iCJcU1wXNR6q4V8w",
  "mount_path": "/uploads/receipt.pdf",
  "type": "file",
  "updated_at": "2026-03-15T10:00:00Z"
}
```

Two different identifiers appear here. The `id` field holds the session resource's own ID, while `file_id` holds the ID of the uploaded file you attached. You also get the `mount_path` in the container, the `type` of `"file"`, and the `created_at` and `updated_at` timestamps.